**Resumption token after a newer response on a thread**

The resumption token to send can change during error handling on a Claude API message thread. With Resumable Messages (beta), a continue request may return an `error_code` that starts with `thread_`, and you might then receive a newer response. Treat it as the next response of the turn. If that response paused, switch to its token from then on.